An organization owner at a city planning department receives a message from the identity team: the app is registered in Microsoft Entra, and here are two long IDs. He wants staff to ask Claude about their mail and files, and needs to know where each ID goes.

Both belong on the Config page of Claude for Government, where the Microsoft 365 connector for Claude Desktop is set up. He selects the **Integrations** category, expands the **Microsoft 365** card and fills in five fields: **Tenant ID**, **Client ID**, **Azure cloud**, **Access** and **Optional tools**. **Tenant ID** takes the value that the Entra application's Overview page labels **Directory (tenant) ID**. **Client ID** takes the value labeled **Application (client) ID** on that same page. He then picks the cloud, reviews the permissions under **Access**, and saves the card.